Claude's monthly recap, a summary of how you have used Claude on Free, Pro, Max and Ultra plans, is generated on demand. Having memory enabled makes it available, but Claude builds it only when you open it. The path is **Settings > Wellbeing**, then "View" under **Reflect**, or the **Settings > Reflect** page in the older Settings layout. If you don't open it, Claude won't create a recap for you.